An internal scheduling API at Farid's e-commerce company returned a single HTTP error, and an engineer's coding session went straight to **Failed** with no second attempt.

Farid's shell script is the `spawn-runner` hook, which the orchestrator runs to start runners on demand in Claude Code self-hosted environments (public beta on Team and Enterprise plans). It uses `set -e`, so it stops at the failing command and exits with that command's own status. Exit 1 is retryable, but 2 or higher blocks the session at its first failure. Many failures land there, such as `22` from `curl --fail` on an HTTP error or `127` when a command isn't installed. An `EXIT` trap that turns such statuses into exit 1 prevents this. A session that is already blocked stays blocked until a user sends it a new message or an Owner selects **Retry** on it in the environment's **Activity** tab.